`format: bedrock-invoke` connects a self-hosted Claude Managed Agents server to a model gateway that accepts Amazon Bedrock's InvokeModel format. These settings suit a gateway with one long-lived key. They name the environment variable that holds the key, `LLM_GATEWAY_KEY`, and never include the key itself. `send_as` delivers the key in the `x-api-key` header.

```yaml
inference:
  provider: gateway
  gateway:
    url: "https://llm-gateway.example.com/v1/model/{model}/invoke"
    format: bedrock-invoke
    model_map:
      claude-sonnet-5: "us.anthropic.claude-sonnet-5"
  credentials:
    supplier: env
    env: { var: LLM_GATEWAY_KEY }
    send_as: { header: x-api-key }
```